**`AADSTS65001` admin consent required**

`AADSTS65001` is a sign-in error that can occur during setup of the remote Microsoft 365 connector for Claude Desktop on 3P. It means a required admin consent step was skipped or left unfinished, for example the one-time consent of Anthropic's connector app into the tenant. Complete admin consent to fix it. For the connector app, an administrator opens this URL with the Directory (tenant) ID in place of `YOUR_TENANT_ID`:

```text
https://login.microsoftonline.com/YOUR_TENANT_ID/adminconsent?client_id=07c030f6-5743-41b7-ba00-0a6e85f37c17
```

Accepting approves the write scopes for every user in the tenant, so revoke them afterward if write actions should be limited.